# Comparison: Code and Configuration Under Anthropic's Python SDK 1.0

The table below sets existing setups beside what version 1.0 of Anthropic's Python SDK does or expects.

| Area | Existing setup | In Python SDK 1.0 |
|---|---|---|
| Interpreter | A Python version older than 3.10 | Python 3.10 or later is required |
| HTTP layer | httpx | httpx2 |
| Legacy Text Completions API | Available but long deprecated | Removed |
| `with_raw_response` on the async client | Code that parses these results | Parsing needs `await response.parse()` |
| `AnthropicBedrock` with no AWS region configured | Defaulted to `us-east-1` | Raises an error |

Two rows describe the foundations that the SDK runs on. The Python floor is now 3.10, and requests travel through httpx2, which Anthropic characterizes as a maintained fork of httpx with a compatible API.

One row is an outright removal. Applications that still call the legacy Text Completions API through the SDK will not find it in version 1.0.

The last two rows change how existing features are used. Async code that obtains a result through `with_raw_response` has to await the parse step:

```python
await response.parse()
```

The `AnthropicBedrock` row concerns a fallback that no longer exists. Where a missing AWS region used to resolve to `us-east-1`, Python SDK 1.0 raises an error, so a deployment that depended on the old default needs a region configured.